An administrator at a research institute placed an upstream carrying a `groups` list first in the Claude apps gateway's configuration and wrote contracted rates for it. Developers then reported that `/usage` in Claude Code showed the model's standard price with the discount multiplier, not the contracted per-token rates.

This follows from how the gateway, on Claude Code v2.1.268 or later, builds the `modelPricing` managed setting it sends to clients. Normally it adds the `pricing.overrides` row of the first upstream that serves each model ID. When that first upstream has a `groups` list, the gateway adds no row for that ID.

Developers then see Claude Code's own rate for the ID, times the `multiplier`. That rate is the model's standard rate when Claude Code recognizes the ID.